**Structuring a catch-up loop for the Compliance API Activity Feed**

*I've built plenty of pollers. What's the production shape here, and does rotating our key reset my position?*

Rotation doesn't reset it: Activity Feed cursors survive key rotation. The loop that fetches everything recorded since your last poll of the Claude Compliance API looks like this in pseudocode:

```text
cursor = stored_cursor
loop:
  page = GET /v1/compliance/activities?before_id={cursor}&limit=5000
  store(page.data)
  if page.first_id is not null:
    cursor = page.first_id
  if not page.has_more: break
persist(cursor)
```

It begins at the stored cursor and writes each page's `data`. The cursor advances only when `first_id` is non-null, so a null never overwrites your position. Iteration ends when `has_more` is false, and the cursor is persisted once, after the loop exits.